**Q: Does the Zoom plugin for Claude have anything on letting a support rep browse a site together with a customer?**

Yes. The Zoom plugin, a partner-built Claude plugin at `partner-built/zoom-plugin` in the GitHub repository anthropics/knowledge-work-plugins, includes a use-case guide titled "Customer Support Co-Browsing". Its path inside the plugin is `skills/general/use-cases/customer-support-cobrowsing.md`. The guide covers real-time collaborative browsing between support agents and customers, with two aims: resolving issues efficiently and helping customers complete forms. It describes an architecture and then walks through implementation steps with the Zoom Cobrowse SDK, starting with a server that issues tokens and continuing with a customer-facing support page.